**The `slack_channel_enabled` error code**

`slack_channel_enabled` is the value of `error.details.error_code` when Anthropic's beta API refuses a Claude Tag Remove Slack Channel request (`DELETE /v1/organizations/claude_tag/slack_channels/{id}`) with status 400. The refusal occurs while `enabled` resolves to `true` for the channel, meaning the value that a read with `include_inherited=true` returns. To proceed, the caller first sets `enabled` to `false` on the channel. The check exists to guard against removing a channel in use by mistake.